Members of a birdwatching club upload sightings all weekend. For each one, the club's app sends Claude the photo, a long field guide prompt that it caches, and a tool definition for recording the species. The developer would like to process the backlog cheaply on Monday and worries that a bulk mode might accept plain text only.

The Message Batches API runs Messages API requests asynchronously at 50% of standard prices, and it supports most Messages API features. Vision, tools and caching are all among them, so the photo, the tool and the cached prompt can stay in each request's `params`.

Async tools are an exception: a batch request can't use the wait tool or put `status` on a `tool_result`. It also can't set `stream`, `speed`, `fallbacks` or `max_tokens: 0`. The developer checks the app's requests for these before passing them to `client.messages.batches.create()` in the TypeScript SDK.